Operators who turn on idle release with `--release-idle-session-min` in a Claude Code self-hosted environment should have a supervisor ready to bring runners back up on a clean filesystem. The reason is that a runner doesn't keep running after letting go of the last session it held: it begins a normal exit. Self-hosted environments, where runners in your own network execute Claude Code cloud sessions, are offered to Team and Enterprise plans as a public beta.